**Q: We run self-hosted Claude Managed Agents. When a turn is refused, we'd like a different model to have a go. Do I have to build that switch into my client, or can something do it for me?**

With self-hosted Claude Managed Agents, your server can request a fallback model for you. A fallback model is another model that can take over a request that was refused. The capability is called model fallback, so look at that before writing the switch into your client.

Note the condition: this applies to the self-hosted form of Claude Managed Agents, where the server making the request is yours. To recognize a refused turn in your own code, check the `session.status_idle` event for `refusal` in `stop_reason.type` or `stop_details.type`.